"No LLM gateway: a gateway set in your shell isn't passed to a session opened from another folder" is a Claude Code message shown in a background session's conversation in place of Claude's reply. The session never received your LLM gateway's address, so its requests fail. It happens when you dispatched, woke or restarted the session from a folder other than the one the message names while `ANTHROPIC_BASE_URL` pointed at the gateway. Before v2.1.302, the session showed a sign-in error such as `Not logged in · Please run /login` and didn't name the folder.